**Can someone show me how to create a cloud environment for Claude Managed Agents in PHP, with restricted networking but package managers and MCP servers still allowed?**

Call the beta method `$client->beta->environments->create` in the Anthropic PHP SDK with a `name` and a `config` array:

```php
$environment = $client->beta->environments->create(
    name: 'my-dev-env',
    config: ['type' => 'cloud', 'networking' => ['type' => 'limited', 'allow_package_managers' => true, 'allow_mcp_servers' => true]],
);
echo "Environment ID: {$environment->id}\n"; // env_...
```

The outer `type` of `cloud` selects the kind of environment. Inside `networking`, the `type` is `limited`, and the flags `allow_package_managers` and `allow_mcp_servers` are both set to `true`. The returned object's `id` begins with `env_`. You pass that value as `environmentID` when you create a session.